A Claude Code session in VS Code can have browser access from its first moment, with no `@browser` mention needed in the prompt box. Two things must be true for that. Claude Code has to be at v2.1.287 or later, because connecting at session start needs that version. And the Chrome integration's shared CLI and VS Code setting has to be switched on. That setting is **Enabled by default**, and with it on, each new VS Code session links to the browser as it launches.